A developer who wants the current state of an organization's security controls on Claude Platform can call the Compliance API's Security posture results endpoint. Its answer covers most of the controls, though not every one, and reflects an evaluation made at request time. To learn exactly when that evaluation happened, read `evaluated_at` at the top level of the JSON body. That value is a UTC time in RFC 3339 format, shared by all the controls returned.